A single blank row, with no "VALUATION STATISTICS" header, marks where company data ends and summary figures begin in the valuation part of a comparable company spreadsheet. Beneath that row come five statistics for every metric: Maximum, 75th percentile, Median, 25th percentile and Minimum, matching the structure used for operating metrics. This layout is prescribed by the comps-analysis skill that Anthropic publishes in the market-researcher plugin of its financial-services repository on GitHub.